**Four ways a Zoom RTMS bot fails**

An RTMS (Real-Time Media Streams) bot is an invisible, read-only service that subscribes to a Zoom meeting's media over WebSockets without appearing in the participant list. The partner-built Zoom plugin in Anthropic's knowledge-work-plugins GitHub repository includes an example of such a bot in `skills/rtms/examples/rtms-bot.md`. Its Troubleshooting part treats four failure modes: a webhook that never arrives, a signaling handshake that fails, a keep-alive timeout, and frequent reconnections.

The earliest failure happens before any connection exists. The bot waits for Zoom to send the `meeting.rtms_started` webhook, which carries the signaling and media WebSocket URLs, and the problem shows itself when the example's waiting function, `waitForRTMSWebhook()`, times out. The guide begins with two checks: the webhook endpoint must be HTTPS and publicly accessible, and `meeting.rtms_started` must be enabled under Event Subscriptions in Zoom Marketplace.

Once the webhook has arrived, the bot opens the signaling WebSocket and sends a handshake with an HMAC-SHA256 signature. A failure at this stage looks like a connection that closes immediately after the handshake. Among the guide's fixes are confirming that the HMAC signature is generated the way the Zoom docs describe and confirming that the timestamp is current, not stale.

The remaining two modes concern connections that drop. A keep-alive timeout announces itself by name, because the connection closes with "Keep-alive timeout". Frequent reconnection appears as a bot that reconnects multiple times and then gives up. For that last case the guide looks beyond the bot's own settings: it recommends monitoring the server's CPU, memory and network, and checking whether too many connection attempts have led to rate limiting.